**Why are intake and drafting two different skills in the litigation-legal plugin? I've sent plenty of demand letters and it feels like an extra step.**

The split is deliberate. In Anthropic's claude-for-legal repository, the `demand-intake` skill collects pre-drafting context such as parties, facts, legal basis and leverage, and it does not draft the letter. Writing the letter is the job of the `demand-draft` skill.

According to the `demand-intake` skill, the two steps are "intentionally separate so counsel can pause for business input, outside counsel consult, or insurance tender before drafting." The last item ties to a question in the intake's strategic block, which asks whether sending without tendering to the insurer waives coverage. Because the intake is saved as its own file, you can stop, consult, and run `/litigation-legal:demand-draft [slug]` afterward.